# Why hook-supplied context isn't duplicated in a subagent

Text that a hook adds to a Claude Code subagent doesn't pile up when the hook fires repeatedly for that subagent. As long as the earlier copy is still in the subagent's context, Claude Code skips the injection. The text comes back after auto-compaction has dropped the earlier copy, at the next run of the hook. This is how the `additionalContext` output of `SubagentStart` behaves on later runs, such as a resume or an in-process teammate handling a new message.